Nothing but dashes fills the three score columns in the test report for a Claude-powered warehouse tool that flags damaged-shipment notes. The developer declared three quality metrics, yet the runner still writes `"grade": true` on each row and stores the detailed numbers under another key.

The report adapter in the `/claude-api build-eval` layout reads per-case scores from `grade` and nowhere else. A bare bool or number next to multiple declared metrics renders as dashes in every metric column. When an eval tracks more than one quality metric, `grade` in `results.jsonl` must be a dict keyed by metric id:

```json
{"grade": {"precision": 1.0, "recall": 1.0, "specificity": 0.0}}
```

The runner should populate every declared id on every case. The ids are the ones listed under `metrics` in `.claude/hillclimb/<flow>/_state.json`.